A sync job written by Hannah, a systems administrator at a retailer, crashed on its first run. It expected every Claude project to report the same set of labels, but one project was missing a label, another returned none, and a third showed a label whose key had been archived.

All three results are normal for Get Project Tags in the Claude Admin API (`GET /v1/organizations/apps/projects/{claude_project_id}/tags`), in beta for eligible Claude Enterprise organizations. In the response's `tags` map, a tag key for which the project has no value is absent. When a project has no tags at all, `tags` is an empty object, `{}`. Archived tag keys are included in the map. Hannah's job should check that a key exists before reading it, accept an empty map, and filter archived keys itself if she doesn't want them.